**Carrying a conversation summary forward after compaction**

Once the Claude API has condensed a long conversation, the summary that stands in for the earlier turns arrives inside the response content. The Python research agent in the Claude Cookbook's context engineering notebook copies it into the assistant message appended to `messages`, so it remains part of the history sent with the next request. The summary text is read from `block.content`, and the block is recognized by its type, `compaction`.

```python
serialized = []
for block in response.content:
    if block.type == "compaction":
        serialized.append({"type": "compaction", "content": block.content})
    # text, tool_use and thinking blocks are copied too
messages.append({"role": "assistant", "content": serialized})
```